# Code review: reconstructing which file reads were cleared

Tool-result clearing on the Claude API removes old tool output from an agent's context. The Python helper `show_cleared_reads(result, keep)` in the Claude Cookbook context engineering notebook (March 20, 2026) reports which `read_file` results were dropped. Here `result.messages` is the conversation and `clearing_events` lists the recorded clearings with their turn numbers.

```python
tool_use_seq: list[tuple[int, str, str]] = []
turn = 0
for msg in result.messages:
    if msg["role"] == "assistant" and isinstance(msg["content"], list):
        turn += 1
        for block in msg["content"]:
            if block.get("type") == "tool_use":
                name = block.get("name", "?")
                path = block.get("input", {}).get("path", "") if name == "read_file" else ""
                tool_use_seq.append((turn, name, path))

last_clear_turn = clearing_events[-1]["turn"]
seq_before = [t for t in tool_use_seq if t[0] < last_clear_turn]
cleared_reads = [(t, p) for (t, n, p) in seq_before[:-keep] if n == "read_file"]
```

**Ordering is handled correctly.** The loop collects every `tool_use` block from the assistant messages, whatever the tool. The slice is applied first and the `read_file` filter second, which matches the rule that the last `keep` tool uses survive a clearing and everything earlier has its result replaced with a placeholder.

**The boundary is strict.** The `<` comparison leaves out calls made at or after the clearing turn, because that clearing does not touch them. The helper counts those reads as surviving, along with the reads in `seq_before[-keep:]`.

**One limitation should stay visible to callers.** The index `clearing_events[-1]` means that only the most recent clearing is considered. When clearing fired several times, a file that was cleared and later read again may be classified wrongly.

**A cross-check is available.** The notebook's trajectory plot draws a dashed vertical line at each turn where clearing fired, so more than one such line for a run signals that this caveat applies. Its summary bars show file-read counts and final context size for each session.